Ben's team has pinned Claude Code at v2.1.325 until its release ships. Meanwhile, a filter that he wrote to screen typed prompts is also blocking results from Claude's scripts, and replies show `UserPromptSubmit operation blocked by hook`. He has been disabling the filter by hand before each long task.

Ben is using Code Mode, the experimental Claude Code feature in which Claude writes JavaScript that makes tool calls. On versions earlier than v2.1.328, a `UserPromptSubmit` hook can receive code output as a prompt and block it. He can keep both his version and his filter by changing the hook: have it look at `source` in its input, and not block when the value is `poll_event`. The code output then gets through. Once the team moves to v2.1.328 or later, `UserPromptSubmit` hooks no longer receive code output, and any check on that output belongs in a `PostToolUse` hook.